**Q: I maintain a small project and I'm nervous about a bot scaring off new people. What does the Claude Code Action external contributor example actually ask Claude to look at, and in what tone?**

The example prompt, in the solutions guide of `anthropics/claude-code-action`, requests a comprehensive review with five focus areas: compliance with project coding standards, proper test coverage (unit and integration), documentation for new features, potential breaking changes, and license header requirements. On tone, it says: "Be welcoming but thorough in your review. Use inline comments for code-specific feedback." The guide gives the expected output as a detailed review that helps new contributors understand project standards. It also warns that the workflow, as written, doesn't run Claude on pull requests from forks.